**Can I get Claude Sonnet 5.5 to check in at predictable moments, or does it only update when it feels like it?**

*I'm new to agents, and a person reviews this one's work as it goes.*

You can ask for it, and Claude Sonnet 5.5 follows that kind of instruction. Begin by deleting anything in your prompt that suppresses updates, for example "hold all findings for the final response." Next, name the points where you want an update in the system prompt. One pattern is a line about what the model is about to do before its first tool call, plus a short recap at the end:

```text
Before your first tool call, say in one line what you are about to do. End with a short recap.
```

Human-in-the-loop work like yours is where these updates help most.